**Q: I've managed paid media for years, and setup is the small part of the job. My understanding is that Markifact's Spotify plugin for Claude also covers the ongoing work, like spend, who sees the ads and performance reporting. Is that correct?**

Yes, that matches what Markifact's listing in the Claude marketplace describes. The plugin is called Spotify Ads by Markifact, and it runs on Markifact's Spotify Ads MCP. Per the listing, that MCP manages budgets, targeting and audiences for Spotify Ads, and it pulls reports as well. Keep in mind how changes are handled: the listing states that each one waits for your approval. An adjustment to a budget, a targeting setting or an audience is therefore held until you have approved it.